Players of a fantasy strategy game can tap "Why this move?" to see the advisor's reasoning, yet the pop-up opens with nothing in it. The Java backend calls Claude Opus 5.6, finds the reasoning block in the reply and reads an empty string from it.

The cause is the thinking display setting on the Claude API. Its default is omitted, which yields empty thinking text, on Fable 5/5.1/5.2, Mythos 5/5.1/5.2, Opus 4.7+ and Sonnet 5+. Visible thinking is opt-in on those models.

In the Java SDK, the opt-in is a `.display(...)` call on the builder for adaptive thinking, the mode where Claude decides when and how much to think:

```java
.thinking(ThinkingConfigAdaptive.builder()
    .display(ThinkingConfigAdaptive.Display.SUMMARIZED)
    .build())
```

The backend then reads the text as before and passes it to the pop-up:

```java
block.thinking().ifPresent(t -> System.out.println(t.thinking()));
```